A location nobody has walked yet is the most dangerous entry in a containment plan, and it must not read as clear. The `ncr-writeup` skill in Anthropic's Claude for Manufacturing plugin marks such a location `qty: 0, checked: false`, meaning not clear and not contained, and reserves `qty: 0, checked: true` for a place where somebody looked and there were no parts. Since plant records cannot show what a customer has installed, `installed_at_customer` very often stays unchecked, and it is still written into the plan in that form.